**What's the difference between `/security-review` and the Security guidance plugin in Claude Code? They sound like the same thing.**

They differ in when they run and what they look at. The `/security-review` command is on demand: you run it, and it makes a security pass over the changes on your current branch.

```
/security-review
```

The Security guidance plugin works during the session, having Claude review and fix vulnerabilities in its own code changes.

Choose `/security-review` when you want to check a branch's changes at a moment you pick, for example once a feature is finished. Choose the plugin when you want Claude checking and fixing the code it writes as the Claude Code session goes along.